An Owner's or Admin's requests are not sent to the organization's Inference hooks endpoint once inspection is limited by role, the setting that Claude Compliance API `inference_hooks_config_updated` activities record as `rbac_inclusion_enabled`. The reason is that built-in roles, User included, never carry the required permission. Broadening a role's "Capability access" to "All capabilities" or "All generally available" does not supply it either. A member is covered only through a custom role that had this specific permission added, and the permission is called the Inference hooks inspection permission.